**Just enabled risk detection. Do I wait until tomorrow for results?**

*It's mid-afternoon here, and I heard that checks only happen once a day. Self-hosted Claude Managed Agents.*

There's no need to wait for the schedule. The first check starts when an administrator turns risk detection on. From then on, a check runs daily, at 6:00 AM UTC by default. Checks never overlap, since only one runs at a time.

The `console.timezone` setting takes an IANA time zone and defaults to `UTC`. It sets the zone for the daily check and also for the times shown in emails:

```yaml
console:
  timezone: Europe/Berlin
```

Put this in the server's settings file and apply the change. If a `console` section already exists there, add the key to it.